A public library's reference chatbot on the Claude API has 800 test cases, too many to vet by hand. For eval sets beyond a few hundred items, a per-case LLM auditor fits: one isolated model call reviews each case. The cost is roughly one cheap-model call per case, so it should be agreed before running.

The auditor prompt has three input slots, for the case's prompt, its reference answer and a description of how the grader decides pass/fail:

```
PROMPT:
{prompt}

REFERENCE ANSWER:
{gold}

GRADER BEHAVIOUR:
{grader_description}
```

Above the slots, the prompt tells the model: "Be conservative - only flag when reasonably confident." Below them comes the list of issues to check, such as ambiguity or a suspect reference, introduced by "For each issue answer yes/no with a one-line reason if yes". The developer adapts the field names to the library eval's own schema.